Tiniest Cloud, a plugin for Claude listed in the marketplace on claude.com, is made up of three included items. The first is the Tiniest Cloud connector, which connects to app.tiniest.cloud. The other two are components called tiny and tiny-design; tiny is about building and deploying projects to Tiniest Cloud, while tiny-design is about how those projects should look and feel.